Rhizome AI, a Claude Marketplace plugin for health authority questions, covers several regulators beyond the FDA and the EMA. Its listing names the UK MHRA, Health Canada, Swissmedic, TGA and BfArM/PEI (Germany) as one group, and gives the content for that group as approvals, assessment reports, guidance, regulations and clinical trials.